Ingrid tests installers for a firm that sells a 64-bit Windows training app with Zoom meetings inside. She wants a list of Microsoft's support libraries to check against each finished package.

For x64 apps built on the Zoom Meeting SDK, the deployment guide in the Zoom plugin (Anthropic's knowledge-work-plugins repository) lists these Microsoft Visual C++ runtime DLLs:

```
concrt140.dll
msvcp140.dll
msvcp140_1.dll
msvcp140_2.dll
msvcp140_codecvt_ids.dll
vccorlib140.dll
vcruntime140.dll
vcruntime140_1.dll
ucrtbase.dll
```

The list also includes a long run of files whose names begin with `api-ms-win-core-`, for example `api-ms-win-core-file-l1-1-0.dll`, and another whose names begin with `api-ms-win-crt-`, for example `api-ms-win-crt-runtime-l1-1-0.dll`. All of them must be distributed with the app. Ingrid looks for them in the same directory as the SDK DLLs, and confirms that `bin/aomhost` has been removed, as an x64 release requires.